**Code review: a Python client for tool use on the Claude API**

The comments apply the behavior recorded in the Claude Cookbook guide "Retrieval augmented generation" (July 2, 2024, older Claude 3 models). The handler functions are the author's own application code.

```python
import json

def on_message_start(message):
    show(message["content"][0])

def on_content_block_delta(delta):
    tool_input = json.loads(delta["partial_json"])

def on_incomplete_tool_use(fragment):
    run_tool(guess_input(fragment))

messages = [
    {"role": "assistant", "content": "The order status is"},
    {"role": "user", "content": "Where is order 4412?"},
]
```

**Comment 1, `on_message_start`.** There is no first item to show. The Message object inside the `message_start` event has empty content, and output arrives only in the content block events that follow.

**Comment 2, `on_content_block_delta`.** This handler assumes that all deltas look alike. Streaming had two kinds: text deltas holding text strings, and input JSON deltas holding pieces of a tool's input object in `partial_json`. Branch on the kind, collect the JSON pieces, and parse after `content_block_stop`.

**Comment 3, `on_incomplete_tool_use`.** Please remove this. Running a tool client-side from a half-finished tool use block is not recommended and could cause errors or unexpected behavior. The fix is a larger `max_tokens` value, which lets the full block come back.

**Comment 4, `messages`.** The author wants to shape how Claude's reply begins. On those Claude 3 models the technique needed two things together: the content carried the "assistant" role, and it sat last in the messages list. Here the role is right and the position is wrong.

```python
messages = [
    {"role": "user", "content": "Where is order 4412?"},
    {"role": "assistant", "content": "The order status is"},
]
```